On most Claude models with both counts listed, `any` or `tool` as the `tool_choice` value costs at least 92 more tool use system prompt tokens than `auto` or `none`. One older group is different: the automatically included prompt that enables tool use moves only from 313 to 315 tokens when a tool is provided. The group consists of Claude Opus 4.1, Claude Opus 4 and Claude Sonnet 4. They are retired apart from Claude Models on Google Cloud (Google managed), and Bedrock also still carries Claude Opus 4.1.